**Opus costs more per run. Did Doppel find it worth paying for in investigations?**

In one test, yes. Anthropic's Doppel case study describes a deep-pivoting test, in which an investigation follows an attacker's unique traits to related sites and infrastructure. From October 5 to 14, 2026, Doppel ran Claude Opus and Claude Sonnet on the same stream of alerts. Each Opus run cost about twice as much, but Opus found about three times as many distinct domains, which made each domain found about 30% cheaper. Results like this are why Doppel measures cost per task completed and not cost per token.